Upkeep of retained data in a customer-held Amazon S3 bucket for Enterprise Frontier Safeguards (EFS) runs through a role that cannot remove an object version. Under `slab/`, `media/`, `slab-manifest/` and the `safeguards-data/` equivalents, it holds these actions:

```hcl
Action = [
  "s3:GetObject",
  "s3:GetObjectVersion",
  "s3:PutObject",
  "s3:DeleteObject",
  "s3:AbortMultipartUpload",
  "s3:ListMultipartUploadParts",
]
```

`s3:DeleteObjectVersion` is absent. Inventory reports and bucket configuration are readable, and `kms:GenerateDataKey` and `kms:Decrypt` work only through S3. `s3:ListBucketMultipartUploads` is included ahead of need: Anthropic was not calling it when the Terraform file was written. The policy is `anthropic-maintenance`, on the `maintenance` role.